**No mobile registered**

**No mobile registered** is a warning that Claude Code's `/config` can show, and it's worth checking for when Remote Control mobile push notifications don't arrive. The fix is to open the Claude app on your phone so that the app can refresh its push token. The warning clears the next time Remote Control, which links the Claude app to the Claude Code session on your machine, connects.